A plain-language description of each agent's job, a few short setup scripts written by Claude, and a laptop terminal to run them in were what one sales rep needed to move his existing agents over. The rep, Shahboz Ibragimov of Anthropic's Japan team, had hesitated because he took the product to be a tool for developers, and he wrote in October 2026 that no infrastructure upkeep had fallen to him since. The product was Claude Managed Agents. People who have no agents yet can use the Console's quickstart, which supplies ready-made agent templates.